**Side by side: resuming by hand or letting the SDK do it**

Resumable Messages (beta, Claude API) offer two ways to carry a long assistant turn past a pause.

**By hand.** The application sends the `anthropic-beta` header `resumption-2026-10-08` and a `resumption` parameter of type `enabled`. When a response pauses, it reads three places: `content` for the complete blocks, `incomplete_content` for unfinished output such as an `incomplete_text` item, and `stop_details.resumption`, whose type is `available` and whose token represents the incomplete block. It then sends the same request again with the complete blocks in an assistant message and the token in `resumption`. The items in `incomplete_content` stay out, because the API replays them.

**Through the SDK.** A helper passed at client creation does this work, up to a limit on resuming requests for each turn. In the Anthropic Python SDK:

```python
from anthropic import Anthropic, BetaAutoResumeMiddleware

client = Anthropic(middleware=[BetaAutoResumeMiddleware(max_resumes=3)])

with client.beta.messages.stream(
    model="claude-opus-5-6",
    max_tokens=32768,
    messages=[{"role": "user", "content": "Write a full-length course on compiler design."}],
) as stream:
    response = stream.get_final_message()

print(response.stop_details)
```

The call has no `resumption` or `betas` argument, since the SDK enables the feature and sends the header. Go uses `betaresumption.WithResumes()`, Rust uses `beta_max_resumes()`, Java uses `BetaAutoResumeInterceptor`, C# uses `BetaAutoResumeHandler`, and TypeScript uses `betaAutoResumeMiddleware()`.

**What the helper leaves to you.** The response it returns can still be unfinished. That happens when the turn reaches the limit, which is three resuming requests with `max_resumes=3`, or when no resumption token is issued. The application should check the last response before treating the course as complete.